**Getting notified that a session needs you**

A Claude Managed Agents session can stop and wait for input, for example when a tool under the `always_ask` permission policy needs approval and no other work remains. Reading the session event stream is one way to see this happen in the beta product. If you would like a notification sent to you at the pause, set up a webhook subscription.